**Checking a model router against the supported list**

The backend of a code-migration service sends small files to a Haiku model and large ones to Opus or Sonnet models. Big rewrites get cut short, and the maintainer wants each route to continue from where it stopped. First he needs to know which routes qualify.

The feature that fits is Resumable Messages, a Claude Platform beta that uses the header `resumption-2026-10-08` and lets a paused turn be resumed. It supports these models:

- **Fable:** `claude-fable-5-2`, `claude-fable-5-1`, `claude-fable-5`
- **Mythos:** `claude-mythos-5-2`, `claude-mythos-5-1`, `claude-mythos-5`
- **Opus:** `claude-opus-5-6`, `claude-opus-5-5`, `claude-opus-5`, `claude-opus-4-8`
- **Sonnet:** `claude-sonnet-5-6`, `claude-sonnet-5-5`, `claude-sonnet-5`
- **Haiku:** `claude-haiku-5-5`

He compares each route's exact model ID with this list. Only one Haiku ID appears, `claude-haiku-5-5`, so the small-file route qualifies if it uses that model.